A scaling rule in the lead agent's `system` prompt moves a code review from spawned threads to a workflow run in Claude Managed Agents (beta). Threads suit a few reviewers; a workflow run, part of dynamic workflows, handles work with many pieces. The rule states the condition and what the run should do: "When the change touches more files than three reviewers can cover, start a workflow run that gives each file to a Concurrency reviewer instead." "Concurrency reviewer" is the `name` of a specialist agent listed under the lead's `workflows.predefined_agents`.